A technical writer named Hana starts each morning by reading yesterday's merged pull requests, editing the docs to match, and posting a summary for her colleagues in Slack. She assumes that automating this would mean writing a job definition in some special format.

With Claude Code's `/schedule` command she describes the job in natural language:

```
/schedule a daily job that looks at all PRs shipped since yesterday and updates our docs based on the changes. Use the Slack MCP to message #docs-update with the changes
```

The request states how often to run, what to do and which tool to use. The Slack MCP is an MCP server, a connection between Claude and an existing tool. The scheduled job runs in the cloud and continues when her laptop is closed. Scheduled cloud jobs are off by default, and her organization's policy may disable them.